For the server to hand a request refused by Claude Fable 5.2 (`claude-fable-5-2`) to another model, a Go program sends it with `client.Beta.Messages.New` and fills in two fields rather than one. The first enables the beta, and the second names the fallback model:

```go
Betas:     []anthropic.AnthropicBeta{anthropic.AnthropicBetaServerSideFallback2026_07_01},
Fallbacks: anthropic.BetaFallbacksParamUnion{OfBetaFallbackArray: []anthropic.BetaFallbackParam{{Model: anthropic.ModelClaudeOpus4_8}}},
```

Together they form a server-side refusal fallback request in the Claude Go SDK. Check the platform before relying on it, as documentation covers the Claude API and Claude Models on Google Cloud (Anthropic managed) and nothing else.